**Q: I've got a startup idea but no technical co-founder. Does Anthropic's founder guide say I need one before I can get a prototype working?**

Anthropic's *The Founder's Playbook: Building an AI-Native Startup* says you don't. Its claim is that a working prototype no longer requires a co-founder with the right stack. What it requires instead is a clear problem and a few focused sessions with a coding agent, meaning an AI tool that writes code for you. The playbook makes a related claim about testing the idea itself: validation cycles that used to take months now take afternoons. Both are Anthropic's claims about how AI shortens a founder's early work, and the prototype claim still depends on having a clear problem to start from.